An agent that depends on a memory store or on skills needs two things that are missing from the OpenShell policy reference for Claude Managed Agents: a writable `/mnt/memory` in the sandbox image, and memory and skill routes in the base policy. Until both are added and the routes are proved, such an agent fails. This gap heads the list of 18 open points in the ARCHITECTURE.md of `managed-agents/self-hosted-sandboxes/openshell-policy`, a directory in Anthropic's claude-quickstarts repository.